**Our cloud team asks where the invoice comes from and how they'd grant access if we adopt the Anthropic-managed Claude option on Google Cloud. What do I tell them?**

Both answers point to Google Cloud. Billing is handled by Google Cloud Marketplace, and access is controlled by Google Cloud IAM.

The offering is called Claude Models on Google Cloud (Anthropic managed), and it launched on October 22, 2026. Anthropic operates the Claude API behind it, and your developers reach that API through your Google Cloud project.

One feature worth mentioning to the team: fast mode, the faster-output option, was available for Claude Opus 5.5 on this platform as of that October 22 launch date.